A gym's front-desk coordinator uses Claude to keep up with membership inquiries. One afternoon she needs something unrelated to follow-ups: a look at a calendar in GoHighLevel. None of the lead-related features she knows seems to match.

Lead Follow-Up for GoHighLevel, the MakeBox plugin she has added to Claude, includes a skill for these cases called `more-gohighlevel-tools`. It reads or changes parts of GoHighLevel other than lead follow-up. It also shows everything MakeBox can do there, which helps when a user isn't sure a task is possible.

The skill works as the fallback: its description says to use it when no other installed skill fits. A calendar request is outside the plugin's follow-up skills, and calendars are among the areas MakeBox's listing names for its more than 700 actions, so this is the skill that applies.